Three ways of using Claude Code are excluded from receiving skills delivered by MCP servers: cloud platforms, claude.ai/code, and the SDKs. Anthropic's Claude changelog entry of November 24, 2026 states that this exclusion applies during the beta. The feature concerned, which lets a server bring its own skills along with its tools, is called Skills over MCP.